A senior partner doubts that AI offers his team anything beyond finishing the same slides a little sooner. He asks a colleague whether the work itself would change.

Strib Walker, Head of Product at the finance AI platform Rogo, addressed that in a Q&A with Anthropic. He said Rogo is about enabling workflows that didn't exist before, "not just speeding things up." Users can create and iterate on full outputs, such as decks and financial models, much earlier in the process, and they can explore multiple directions in parallel without the usual time constraints. Walker said this changes how work gets scoped and executed and opens up a more iterative, exploratory way of working. On doubters, his observation was that users often go from skepticism to excitement once they see something usable emerge, and that the shift tends to stick once they validate the results.